Noura builds a Model Context Protocol (MCP) server for a logistics company and wants to try the upcoming specification before it is locked, instead of discovering breakage on release day.

The Tier 1 SDK betas are made for this. SDKs ranked Tier 1 under MCP's tiering policy publish beta versions 1.5 months before a specification release, and stable versions before the specification is published. Hard freeze, after which only critical fixes are allowed, arrives 1 month before release, so client and server developers like Noura get half a month to report issues.

Two limits apply. The deadlines cover the features that the tiering policy requires, not experimental features or extensions. And SDKs in other tiers are only encouraged to publish betas on the same schedule, so Noura should check which tier her SDK belongs to before planning around the date.